**Need a curl example for replacing our Claude organization's IP allowlist.**

**Answer:** This calls the Claude API's beta Replace IP Allowlist endpoint, `POST /v1/organizations/ip_allowlist`, available to Claude Enterprise and Claude Console organizations:

```bash
curl https://api.anthropic.com/v1/organizations/ip_allowlist \
    -H 'Content-Type: application/json' \
    -H 'anthropic-version: 2026-10-21' \
    -H 'anthropic-beta: admin-ip-allowlist-2026-10-22' \
    -H "Authorization: Bearer $ANTHROPIC_API_KEY" \
    -d '{
          "ip_ranges": ["192.0.2.0/24", "2001:db8::/48"],
          "ip_ranges_version": "<version from the read>"
        }'
```

Fill in `ip_ranges_version` with the value from the read your change is based on. The `anthropic-version` header is optional, while the `anthropic-beta` header is required and its absence gives `404`. Put every range you want to keep in `ip_ranges`, since the call removes any range that is left out.